**Q: Backend job, my own Zoom account, nobody logging in. Which grant type?**

Use `account_credentials`. The `zoom-oauth` skill in the Zoom plugin for Claude (anthropics/knowledge-work-plugins) calls this use case Account Authorization and recommends it for backend automation on your own account. It requires a Server-to-Server app, which is why it is also called S2S OAuth. The skill gives three industry names for the same pattern: Client Credentials Grant, M2M (Machine-to-Machine) and two-legged OAuth, meaning that no user is involved. Despite the first of those names, the grant type for this Zoom flow is `account_credentials`; the skill lists `client_credentials` under the chatbot-scoped Client Authorization.